**IAM setup for the role that scheduled Claude agents run as on AWS: who assumes it, and what must it allow?**

On Claude Platform on AWS, each run of a Claude Managed Agents scheduled deployment (beta) creates its session as the IAM role named in the agent's `execution_identity` field. Configure two things on that role. Its trust policy has to let the `aws-external-anthropic.amazonaws.com` service principal call both `sts:AssumeRole` and `sts:SetSourceIdentity`. Its permissions have to allow three actions: `aws-external-anthropic:CreateSession`, `sts:GetWebIdentityToken`, and `sts:TagGetWebIdentityToken`. Separately, the principal that sets the role on the agent needs `iam:PassRole` on it.